Lena's settings screen for a screenwriting tool lets each writer pick which model powers the background research agent. She copied in every model name she had seen, and now wants the dropdown limited to valid choices.

The agent runs on Claude Managed Agents, Anthropic's beta agent harness, where the model is part of the agent definition along with the system prompt, tools, MCP servers and skills. It supports these twenty models:

```
claude-fable-5-2
claude-mythos-5-2
claude-fable-5-1
claude-mythos-5-1
claude-fable-5
claude-mythos-5
claude-mythos-preview
claude-opus-5-6
claude-opus-5-5
claude-opus-5
claude-sonnet-5-6
claude-sonnet-5-5
claude-sonnet-5
claude-haiku-5-5
claude-haiku-4-5-20251001
claude-opus-4-8
claude-opus-4-7
claude-opus-4-6
claude-sonnet-4-6
claude-opus-4-5-20251101
```

Two identifiers carry a date suffix that Lena must keep exactly: `claude-haiku-4-5-20251001` and `claude-opus-4-5-20251101`. Any name missing from this list comes out of the dropdown.